`thinking_dropped` is an entry type in the `input_transformations` array of a Claude Messages API response (beta header `thinking-binding-controls-2026-08-01`). It means that a replayed thinking block was removed from the request. A typical entry:

```json
{"type": "thinking_dropped", "path": "messages.7.content.0", "reason": "prefix_binding_mismatch"}
```

The `path` indexes the `messages` array as you sent it. The `reason` in this example says that the conversation history before the block changed, so the block failed the preserved-thinking check.